Lucía's research agent has several threads in a session, yet her logs show tool calls finishing strictly one after another. A slow lookup in one thread holds up the others.

This is the default in the Anthropic TypeScript SDK: calls run one at a time. Version 1.16.0 (2026-12-01) added `maxConcurrentCalls` to the session tool runner and to the environment worker to change that. With a value above 1, or `null` for no limit, the calls of different session threads run concurrently.

```ts
maxConcurrentCalls: 4     // above 1: different threads' calls run concurrently
maxConcurrentCalls: null  // no limit
```

Upgrading alone changes nothing, because the one-at-a-time default was kept. Lucía moves to 1.16.0 or later and sets `maxConcurrentCalls` on the session tool runner or the environment worker that she uses. The concurrency applies to calls of different session threads.